# Code review: matchers in a Claude Code hooks configuration

The goal of this change is to alert separately on permission prompts and idle sessions, and to log when the `reviewer` subagent from the plugin `my-plugin` finishes.

```json
{
  "hooks": {
    "Notification": [
      {
        "matcher": "permission_prompt",
        "hooks": [{ "type": "command", "command": "/path/to/permission-alert.sh" }]
      }
    ],
    "SubagentStop": [
      {
        "matcher": "*",
        "hooks": [{ "type": "command", "command": "/path/to/log-reviewer.sh" }]
      }
    ]
  }
}
```

**Comment 1: the idle alert is missing.** A matcher decides which events reach a handler, and for `Notification` it selects the notification type. A different handler needs a separate entry in the `hooks.Notification` array. Please add:

```json
{
  "matcher": "idle_prompt",
  "hooks": [{ "type": "command", "command": "/path/to/idle-notification.sh" }]
}
```

**Comment 2: `"*"` is too broad.** It isn't limited to the reviewer, and it also runs for `SubagentStop` events whose `agent_type` is empty. The same goes for an omitted matcher, `""`, or a regular expression able to match an empty string. A matcher that names agent types skips those events.

**Comment 3: use the plugin-scoped name.** Replacing `"*"` with `reviewer` would name the wrong thing, because a plugin's subagent has the agent type `my-plugin:reviewer`. The colon puts the matcher on the regular-expression path, so anchor it for an exact match: `"matcher": "^my-plugin:reviewer$"`.

**Comment 4: naming for future entries.** `SubagentStart` and `SubagentStop` accept the same values. Built-in agents go by names like `general-purpose`, `Explore` and `Plan`. A custom subagent goes by the `name` in its frontmatter, and its filename doesn't count.